Forty companies subscribe to a chatbot-building platform powered by Claude. Thirty-seven use it only for their own staff, while three put Claude in front of their own customers. The developer needs to know how many identities to set up for attributing requests.

The platform is classified as a promptable offering, and all forty companies are eligible for Enterprise Frontier Safeguards (EFS) and will be served with it. Under EFS, a promptable offering uses a single user profile for each end customer, that is, each subscribing company. An end customer that serves Claude to its own customers gets two.

The count is 37 profiles for the first group plus 6 for the three that serve Claude onward, 43 in total. Each request carries the ID of the relevant user profile.